Destroying a protected resource with the Anthropic Terraform provider takes more than one apply: protection has to be turned off in an apply before the one that destroys the resource. Removing the resource block is no shortcut, because the guard survives that edit, unlike `lifecycle { prevent_destroy = true }`. Both behaviors have the same cause, which is that the provider takes the value of `deletion_protection` from Terraform state.